# Workspaces in a Claude Platform Organization

A workspace is the unit that Claude Platform uses to divide an organization's Claude API usage. One company might keep a workspace for each project, another for each environment, and a third for each team. Whatever the split, billing and administration remain centralized in the organization.

## The default workspace and additional workspaces

Every organization has a default workspace. It is permanent: renaming, archiving and deleting are all ruled out. It also keeps no member list of its own, since a person's organization role decides their access to it.

Additional workspaces are more configurable. Each one can be given its own members, service accounts, Developer API keys and resource limits.

## Identifiers

Workspace IDs begin with `wrkspc_`, as in `wrkspc_01JwQvzr7rXLA5AGx3HKfFUJ`. The default workspace is no exception and has an ID of the same form.

## How many workspaces an organization can have

By default the ceiling is 1,000 workspaces for each organization. Archived workspaces do not count toward it, and neither does the default workspace. An organization with 1,000 active additional workspaces is therefore full, and an attempt to create another fails with a `400` error whose message is `Workspace limit reached`. The organization's account team is the contact when more are needed.

## How keys relate to workspaces

A Developer API key has one of two scopes. A key scoped to a single workspace reaches only the resources inside that workspace, so a key for a staging workspace cannot touch what lives in a production workspace. A key scoped to the organization is not tied to one workspace. The caller chooses the workspace by sending a workspace ID header on each Claude API request.